**Design Note: Running One Set of Agent Skills on Microsoft Foundry and the Claude API**

*Context.* Our team maintains several custom Agent Skills, which are packages of instructions and scripts that Claude uses when relevant. One service calls the Messages API on Microsoft Foundry. A second service is built with Managed Agents on the Claude API.

*Foundry service.* Skills work on Foundry through the Messages API with all models, provided that the deployment is Hosted on Anthropic. We will confirm the deployment type before enabling the feature.

*Backup job.* The first draft retrieved each skill version's files with this call:

```
GET /v1/skills/{skill_id}/versions/{version}/content
```

That download endpoint is unsupported on Foundry. We will therefore keep the Skill files in our own version control and drop the download step for that platform.

*Managed Agents service.* Skills reach an agent in one of two ways: they are attached in the agent's `skills` array, or they are loaded from a GitHub repository that is mounted on the session. Our files will already live in GitHub, so we choose the mounted repository.

*Data handling record.* For the service inventory, two statuses are noted. Zero data retention (ZDR) does not cover Agent Skills, and Skill data is retained according to the standard policy. The feature is also not HIPAA eligible. The endpoints concerned in both cases are `/v1/skills` and `/v1/messages` when the request uses `skills`.